A contracts manager at a hospital supplier is new to Anthropic's claude-for-legal repository and has installed its commercial-legal plugin. She wonders which of her daily questions fit the skill that handles amended agreements.

The description of the amendment-history skill lists the requests it is meant for. They include "what changed in this contract over time", "show me the amendment history", "where's the latest [clause]" and "how has [provision] evolved", with the bracketed words replaced by a real clause, such as termination. The skill also applies when a user uploads multiple versions of an agreement. These cases share one need: seeing how a contract moved across its base agreement and amendments. The skill answers with either a summary of all changes or a trace of one provision to its controlling language.